# Comparing the three ways to create a hookify rule

Hookify, a plugin in Anthropic's GitHub repository anthropics/claude-plugins-official, lets users prevent unwanted behaviors with custom hooks while leaving `hooks.json` files alone. A rule is a simple markdown configuration file defining a pattern to watch for, and three routes lead to one.

| Route | What you do | What happens |
|---|---|---|
| Explicit instruction | Run `/hookify Don't use console.log in production files` | Hookify analyzes the request and creates the rule file |
| Manual | Write a file such as `.claude/hookify.my-rule.local.md` | You supply the frontmatter and the message yourself |
| Conversation analysis | Run `/hookify` without arguments | Hookify analyzes the recent conversation to find behaviors to prevent |

Two of the routes use the same command, and the presence of arguments decides which one runs. With arguments, you state the behavior. Without them, the conversation supplies the material.

`/hookify` is one of four commands in the plugin. The other three do not create rules:

- `/hookify:help` shows the help.
- `/hookify:list` lists all configured hooks.
- `/hookify:configure` enables or disables existing hooks interactively.

Whichever route produced it, a rule belongs in a file matching `.claude/hookify.*.local.md`. These files should be git-ignored, so add them to `.gitignore` if needed. A rule that is no longer wanted can be switched off by setting `enabled: false` in its frontmatter, or by deleting the file.